**The 2-hour life of a free ngrok URL**

Two hours is how long a free ngrok URL lasts, according to the Zoom plugin's Team Chat troubleshooting guide (a partner-built plugin in anthropics/knowledge-work-plugins). A developer who receives Zoom Team Chat webhooks through such a URL can get going again quickly by restarting ngrok and entering the current address as the app's Bot Endpoint URL in Zoom Marketplace. Paying for an ngrok plan, or deploying to production, is the lasting remedy the guide names. The symptom of the expiry is the error "ngrok session expired".